The `draft-announcement` command in the partner-built Slack plugin sets two rules on the layout of announcement text. One concerns paragraph length: "Keep paragraphs short (2-3 sentences max)." The other concerns lists, and says that bullet points should be used for lists of items or action steps. Both appear among the Slack formatting best practices that Claude is told to follow while composing the announcement.